**Which headers go on a request to `/v1/organizations/cost_report`? Auth and version, specifically.**

Anthropic's documented example for Get Cost Report, the legacy Claude API endpoint that reports an organization's daily costs, sends two headers. Authentication is a bearer token, `Authorization: Bearer $ANTHROPIC_API_KEY`, and the version header is `anthropic-version: 2026-10-21`.

```bash
curl -G https://api.anthropic.com/v1/organizations/cost_report \
    -H 'anthropic-version: 2026-10-21' \
    -H "Authorization: Bearer $ANTHROPIC_API_KEY" \
    -d 'starting_at=2024-10-30T23:58:27.427722Z'
```

The authorization header is wrapped in double quotes so that your shell expands the `ANTHROPIC_API_KEY` environment variable. In the endpoint's reference, `anthropic-version` and `anthropic-beta` are both listed as optional headers. New integrations should use `GET /v1/organizations/analytics/cost` in the Usage and Cost Analytics API rather than this legacy endpoint.